Among the terms that the vendor-ai-review skill in Anthropic's claude-for-legal repository has Claude check in a vendor AI agreement, three concern the model and what it produces. For model changes, Claude looks for a notice obligation on material changes and whether version pinning is available. For output ownership/IP, it looks at who owns AI-generated content, any license-back to the vendor on outputs and any IP indemnity. For liability for outputs, it examines whether the vendor accepts any liability for harmful, incorrect or infringing outputs, along with the cap structure and carve-outs.